Luis, a data analyst on a Pro plan, reopened a usage overview that he had first viewed in early November. It covered his chats but none of his cloud Claude Code sessions.

The save date is the likely cause. A Claude monthly recap (the Reflect page, available on Free, Pro, Max and Ultra plans with memory on) that was saved before November 24 doesn't include sessions until you regenerate it.

On the web or Claude Desktop, Luis goes to **Settings > Wellbeing**, selects "View" under **Reflect** (**Settings > Reflect** in the older Settings layout), picks the range in the dropdown at the top, and clicks the refresh icon next to it. That regenerates the recap for the current range. A new recap can replace the one for the same months, and work that runs only on his computer still isn't included.